**Section 11 of Anthropic's Privacy Policy**

Section 11 of Anthropic's Privacy Policy became the home of the policy's regional supplemental disclosures in the update effective January 12, 2026. Anthropic consolidated those disclosures under that one section and described the change as minor. The same update made one other minor change, which was adding a link to the new Consumer Health Data Privacy Policy.